Bloomberg Law, a plugin in the Claude marketplace, does more than search court dockets. Its listing names three further capabilities: retrieving docket details and filing information, monitoring matters with alerts and tracks, and surfacing litigation insights. All three come through the plugin's connection between Claude and Bloomberg Law MCP, which gives access to federal and state court dockets.